Files keep appearing in a logistics software vendor's review folders, yet the on-call pager stays silent. The vendor offers a Claude-based shipment assistant to freight companies through Google Cloud, with Enterprise Frontier Safeguards (EFS) turned on. EFS, which is in beta (Google Cloud calls it Preview), stores retained prompts and responses in the vendor's own Cloud Storage bucket.

The team already created bucket notifications for the `review-cases/` and `review-notices/` prefixes, so each new or updated file under them sends a message to the `efs-cases` Pub/Sub topic. The missing piece is a subscription. To get alerts, the platform creates a Pub/Sub subscription on `efs-cases` for its ticketing or on-call tool. That connects the messages to the tool the team watches, so that a Safety Case to review or a Safety Notice reaches someone.